Changes to an Agent Skill need to be exercised somewhere before production agents depend on them. Running the newest version serves that purpose, because the team can validate what changed ahead of promotion. For this reason, development and testing environments should track the latest Skill versions, while production stays pinned to specific ones. The split between latest and pinned is part of the recommended versioning strategy for Skills in an enterprise.